"How long does Anthropic keep my shell open?" asks a developer building a homework-help sandbox for a tutoring company, who wants each student's terminal closed when the lesson ends. Anthropic keeps no shell at all. With the bash tool (`bash_20250124`) on the Claude API, the shell is a process inside the developer's own application, and the API is stateless: nothing about the shell session travels from one request to the next.

The tutoring company's code therefore decides three things: when a session starts, how long it lives, and when it gets restarted. The developer can launch a bash process as a lesson opens, run each command Claude requests inside it, and end the process when the student leaves. The link between a lesson and its bash process is tracked in the application, since the API holds no record of it.